A data analyst, Luis, inherited a Claude Code slash command from a teammate and suspects the settings at the top of the file are wrong. He asks which mistakes to look for first.

Those settings are the YAML frontmatter, and the plugin-dev plugin's frontmatter reference lists three common errors with their fixes. The first is invalid YAML syntax, and the fix is to validate the YAML. The second is an incorrect tool specification, where Bash is listed with no command filter:

```yaml
allowed-tools: Bash  # ❌ Missing command filter
```

The fix is the `Bash(git:*)` format, which permits only git commands. The third is an invalid model name:

```yaml
model: gpt4  # ❌ Not a valid Claude model
```

Here Luis should substitute `sonnet`, `opus` or `haiku`, the values the `model` field takes.